**Checking whether links explain a partial Claude Code restore**

Links are among the reasons a `/rewind` code restore in Claude Code leaves tracked files untouched, so it helps to see which ones a project has. On macOS or Linux, hard-linked files and symlinks each need their own search. For hard-linked files, run:

```bash
find . -type f -links +1
```

For symlinks, run:

```bash
find . -type l
```